**Listing only one kind of rate-limit group**

Suppose you want just the model-family limits of your organization and none of the entries for other API surfaces. The Claude API's List Organization Rate Limits endpoint can narrow its output by group type: choose `model_group`, `web_search`, `token_count`, `skills`, `files` or `batch`, and send the choice in the optional query parameter `group_type`.

```
GET /v1/organizations/rate_limits?group_type=model_group
```